# Lecture notes: narrowing by action and narrowing by resource on Claude Platform on AWS

AWS IAM policies for Claude Platform on AWS can be limited along two axes: which actions they list and which resources they name. Workspace provisioning and feature lockdown illustrate one axis each.

**Case 1: a wide resource with few actions.** Workspaces can be created, updated or archived through the Admin API, in the AWS Console, or in the Claude Console by someone with the Admin role. When a CI/CD role automates the job, this policy supplies the permissions and includes no inference rights:

```json
{
  "Version": "2012-10-17",
  "Statement": [
    {
      "Effect": "Allow",
      "Action": [
        "aws-external-anthropic:CreateWorkspace",
        "aws-external-anthropic:GetWorkspace",
        "aws-external-anthropic:ListWorkspaces",
        "aws-external-anthropic:UpdateWorkspace",
        "aws-external-anthropic:ArchiveWorkspace"
      ],
      "Resource": "*"
    }
  ]
}
```

The resource is a wildcard out of necessity. `CreateWorkspace` and `ListWorkspaces` operate at the account level, where a workspace ARN has no effect.

**Case 2: one resource, with permissions removed.** The feature lockdown for a workspace that handles Zero Data Retention (ZDR) data denies `aws-external-anthropic:CreateBatchInference` and `aws-external-anthropic:CreateFile` on a single ARN of the form `arn:aws:aws-external-anthropic:{region}:{account-id}:workspace/{workspace-id}`. It blocks creation only.

| | Provisioning | ZDR lockdown |
| --- | --- | --- |
| Effect | `Allow` | `Deny` |
| Resource | `"*"` | One workspace ARN |
| Grants permissions itself | Yes, for workspace management | No |
| Needs a companion Allow policy | Not for the five listed actions | Yes, such as `AnthropicInferenceAccess` |

**Point to remember for the exam.** The provisioning policy stays away from model calls through its action list, while the lockdown confines its reach through its ARN.